Funnel's plugin listing in the Claude marketplace offers three sample questions that a user can ask Claude. The first is "Compare my spend, CPA, ROAS, and revenue across all my marketing channels in the last 6 months", where CPA means cost per acquisition and ROAS means return on ad spend. The second is "How am I pacing towards my budget and revenue target?" The third is "Which campaigns generated the most HubSpot pipeline?"